**When does a cached JSON schema expire on the Claude API?**

*Is the 24-hour schema cache counted from the first request or from the latest one? Any catches?*

From the latest: the schema is cached for up to 24 hours since last use. Structured outputs and strict tool use (`strict: true` on tools) share one grammar pipeline on `/v1/messages`, which caches only the JSON schema and stores no prompts or outputs. Both are HIPAA eligible and "Yes (qualified)" for zero data retention (ZDR), the rating used when a bounded technical artifact is briefly retained.

There are two catches. Protected health information (PHI) must not appear in JSON schema definitions. Also, under Enterprise Frontier Safeguards ZDR (beta), a customer-managed key turns off structured outputs with Claude Fable and Claude Mythos models.